Vibecode's work with Anthropic began with an observation by its founding team. They saw early Claude models, Sonnet 3.5 through 3.7, generating high-quality web applications. According to Anthropic's case study on Vibecode, the team reasoned that if Claude could build for the web, it should be able to build for mobile too.